**Q: What did the join sequence for a Zoom Meeting SDK bot look like before the February 2026 change?**

The Zoom plugin's bot-authentication reference lays out the pre-February 2026 flow in three steps. The bot generates its JWT signature with role 0 (participant). If the meeting admits only authenticated users, it also fetches a ZAK (Zoom Access Key) token; otherwise that step is skipped. It then calls `ZoomMtg.join`, where `zak` is optional:

```javascript
const signature = await generateSignature(sdkKey, sdkSecret, meetingNumber, 0);

let zakToken = null;
if (meetingRequiresAuth) {
  zakToken = await getZAKToken(accessToken);
}

await ZoomMtg.join({
  signature: signature,
  sdkKey: sdkKey,
  meetingNumber: meetingNumber,
  passWord: password,
  userName: "Meeting Bot",
  zak: zakToken,  // Optional
});
```

`generateSignature` and `getZAKToken` are helper functions in your own app.